To run a script in a browser page with the beta Messages API for Claude, the call carries the code as a string and may also say which tab to act on. Omitting the tab sends the action to whichever tab is active. The code goes in `text`, and the tab goes in the optional `tab_id`, which is a string or null. Together they form the input of the browser toolset's `javascript_exec` action.

```json
{
  "text": "1 + 1"
}
```